The IT administrator at a logistics company messages a developer: "The new policy is out." The developer's Claude Code session, open since morning, behaves exactly as before.

Policies of this kind are managed settings, the values an organization deploys to its people through `managed-settings.json` or another managed source. They arrive in a running session on a delivery schedule, so the first move is to restart the session.

After the restart, the developer runs `/status` and reads which managed source it names. If that source differs from the one the administrator edited, a managed source with higher priority is the one Claude Code applies. The developer can pass that name back to the administrator, who then knows the edit went into a source that is being outranked.